**Where do the token savings in programmatic tool calling actually come from? The tools return the same data either way.**

The amount of data is the same, but it travels to a different place. In programmatic tool calling on the Claude API, Claude writes Python that calls your tools inside a code execution container. Each result you return is handed to that running code, and intermediate results are not loaded into the context window. The script can filter rows, total them, or keep only the matches before anything reaches the model. Once all code execution has completed, Claude receives the final output and continues the task from there, so only that reduced output is reasoned over.

The feature requires the code execution tool at version `code_execution_20260120` or later on a supported model, for example claude-sonnet-5-6.